# Oral exam with model answers: 5-minute and 1-hour caching on the Claude API

**Examiner: A request has `cache_control` breakpoints with both TTLs (cache lifetimes). State the charge.**
Three positions decide it. `A` is the token count at the last hit, or 0 without one. `B` is the count at the last 1-hour block beyond `A`, falling back to `A`. `C` is the count at the last breakpoint. I pay reads for `A`, 1-hour writes for `B - A`, and 5-minute writes for `C - B`.

**Suppose a 1-hour hit at 2,000 tokens, 1-hour misses at 4,000, 6,000 and 9,000, and a 5-minute miss at 10,500.**
That gives 2,000 read, 7,000 written for an hour and 1,500 written for 5 minutes. A `B` or `C` above `A` is always a miss.

**The first breakpoint misses too.**
Then `A` is 0, leaving 9,000 and 1,500 tokens of writes with no read.

**Now only two breakpoints: a 1-hour miss, then a 5-minute hit.**
All three positions land on the hit, so the whole cached prefix is a read.

**Can a 5-minute hit fail to set `A`?**
Yes. It doesn't count when a 1-hour `cache_control` block that follows it misses. In your last case the miss came earlier, so the hit stood.

**A request reads an entry cached for 5 minutes but now specifies `"ttl": "1h"`.**
The read restarts that entry's 5-minute lifetime regardless.

**Would you move a system prompt sent every minute to one hour, for speed?**
I wouldn't. At that cadence the 5-minute cache refreshes at no additional charge, and the durations match on latency. Long documents generally see better time-to-first-token under either.